# Worked example: following a pull request task in Claude Code agent view

Priya runs Claude Code v2.1.207 and opens agent view, the research-preview screen for background sessions, with `claude agents`. She wants a session to handle review comments on an existing pull request.

She pastes the review notes into the dispatch input, where they collapse to `[Pasted text #1]`. To reread them she pastes the same text again, and the placeholder expands. Version 2.1.207 introduced that; earlier, a second placeholder was added. Another row on her screen belongs to a session named by accepting a plan, and it shows that name, also a v2.1.207 change.

The new row reports progress in the session's own words, because v2.1.205 replaced raw tool invocations and `done/total` counts with a one-line report and opened directory-grouped rows with a colored state word. Her report runs to the terminal's right edge, since v2.1.206 lifted the original 64-column cut.

The session comments on the pull request with `gh`, and agent view links the two even though the session never created or checked it out. Version 2.1.205 extended linking to editing, commenting on, closing, or marking ready with `gh`. It also linked on a push when the local branch name doesn't match, and when the creating command's output exceeded the inline limit.

Later the session needs input. Priya peeks at it without attaching and finds the exact question above the reply input, a v2.1.205 addition. The panel starts with the sentence the row cut off and shows `waiting 3m` on a single line, as v2.1.207 arranged.